# Questions and Answers on the House Rules of initiating-coverage

These answers cover `initiating-coverage`, the skill in Anthropic's anthropics/financial-services repository that drafts first-time equity research coverage reports in five tasks.

**What format do the reports follow?**
The skill says that they follow institutional standards, and it cites JPMorgan, Goldman Sachs and Morgan Stanley format.

**Can the font be changed?**
Yes. All documents default to Times New Roman, and a user who specifies otherwise overrides that default.

**What happens if a user insists on all five tasks at once?**
The skill tells Claude not to chain them. Faced with an explicit request for all 5 tasks or the entire workflow, Claude is to explain that only one task can be run at a time and then ask, "Would you like to start with Task 1 (Company Research)?"

**Why is there a one-task limit?**
The stated reason is that it "allows for better quality control and review at each stage." The scripted reply that Claude is given for this situation also says that a seamless end-to-end workflow is being worked on, and that each task has to be completed separately for now.

**Will a task come with a summary or a list of next steps?**
The deliverables policy rules those out. Claude is told to hand over only the outputs specified for the task. The policy bars completion summaries, executive summaries, quick reference guides, next steps documents, task completion reports and any other "helpful" documentation that is not explicitly specified.

**What is the objection to such extras?**
The skill gives two grounds: they waste context, and they are not part of the professional workflow. It closes the policy with "If a deliverable is not listed above, DO NOT CREATE IT."